**`CLAUDE_CODE_SUBAGENT_MODEL_FORCE` set alone**

`CLAUDE_CODE_SUBAGENT_MODEL_FORCE` (Claude Code v2.1.257 or later), set without `CLAUDE_CODE_SUBAGENT_MODEL`, runs subagents on the main conversation's model. The built-in Explore subagent is the exception and follows its own rule. Explore uses the parent conversation's model, but when that is Fable the connection decides. It runs on the Opus model that the `opus` alias resolves to with a Claude subscription, an Anthropic Console account, or an LLM gateway reached through `ANTHROPIC_BASE_URL`. It stays on Fable on Amazon Bedrock, Google Cloud's Agent Platform, Microsoft Foundry, Claude Platform on AWS, or a Claude apps gateway.

```json
{
  "env": {
    "CLAUDE_CODE_SUBAGENT_MODEL_FORCE": "1"
  }
}
```